**Primary SCIM email**

The primary SCIM email is the address that an identity provider sends for each person when it pushes directory entries to Claude for Government. It should be the address the person signs in with. A new entry that carries a different address creates a second account once a provisioning rule, which places directory users in an organization, applies to it. A deactivation in the directory then fails to reach the account that the person actually uses.